More than 160 lab tests a year, used to monitor more than 1,000 diseases and to help uncover possible causes of unexplained symptoms, are what members get from Function. Areas tested include immunity, autoimmunity, inflammation, nutrients, toxins, kidneys, liver, thyroid, hormones and the heart, among others. This is the service that Claude reaches through the Function Health connector.